An operations assistant at a boat dealership has been asked to write down everything a proposed lead-capture add-on for Claude makes available, so the sales team can decide whether to try it. She needs the exact names and the count.

The add-on is Mojo — Pocket Capture, a connector in the Claude marketplace for leads gathered through QR codes, links and forms. Its listing shows 16 tools:

```
capture_point_stats
capture_velocity
create_draft
data_quality
get_creation_contract
get_draft
get_lead
list_capture_points
list_drafts
list_forms
list_tasks
plan_for_goal
search_leads
setup_health
unused_capabilities
who_to_follow_up
```

Two statements from the listing belong in her note beside the names. Every tool touching data is described as read-only, and any new form or capture point that the connector proposes lands in Pocket Capture as a draft for the user to review and approve.